**Comparison: two missing inputs in a bid/no-bid recommendation**

The `customer-inquiry-intake` skill in the Claude for Manufacturing plugin recommends whether a plant should bid on a customer's request. Its bid/no-bid reference names two degradations, meaning cases where the recommendation is made with an input missing. Both must be stated in the recommendation and never left silent.

| | No capability profile | No cost history |
|---|---|---|
| What is missing | The record, captured during `onboarding`, of materials, processes, size envelope, demonstrated tolerance capability and certifications held | Closed work orders showing what comparable prior jobs actually cost |
| What the recommendation becomes | Constraint-free | Scored on capability and dates alone |
| What could not be done | Manufacturability could not be checked against a profile that was not there | No comparable job could be found, so the commercial half of the judgment is missing |
| What Claude must do | Say that the recommendation is constraint-free | Say that only capability and dates were scored |

The first gap is hard for a reader to detect, because an unqualified "bid" that never ran the manufacturability check reads exactly like one that passed it. The second follows a chain: no closed work orders means no comparable, and no comparable means no commercial half.

One rule covers both columns, and the reference attributes it to a shared file, cited by the relative path `../../../shared/absent-is-not-zero.md`. Under that rule a recommendation must name whatever it could not check. One that fails to do so is "confident in exactly the shape of a recommendation that checked everything."